**Talking to Claude when your hands are busy**

Someone whose hands are occupied but whose mind is free can still work with Claude by speaking aloud and hearing Claude answer in a voice. No typed prompt or on-screen reading is required, and the whole exchange can take place as speech. If typing becomes more convenient, the same conversation can move to text and back again. The Claude apps call this feature voice mode.